"The Complete Guide to Building Skills for Claude" is Anthropic's guide to creating skills, which are folders of instructions that teach Claude tasks or workflows. It lists four things readers will learn: technical requirements and best practices for skill structure, patterns for standalone skills and MCP-enhanced workflows, patterns Anthropic has seen work well across different use cases, and how to test, iterate on and distribute skills. The material applies whether a skill is built for oneself, a team or the community.